A DevOps engineer runs long coding sessions through his company's cloud provider account and often has the assistant split work off to helper agents. He wants stored context to last longer, and he does not want to pay for the same context again in every helper.

Claude Code addresses both concerns, according to Anthropic's article on Claude Opus 5.5 and context-heavy sessions. Developers on API keys and cloud providers can now set a one-hour cache lifetime, which subscribers already had. Forked subagents, the helpers that take on delegated work, start from the parent's cache instead of paying for the same context a second time. Anthropic presents these as changes that make the cache more useful for longer-running and delegated sessions, and it recommends the one-hour lifetime for long sessions on an API key or cloud provider.